Sites that need a key are unavailable to some of the Home Screen widgets that Claude makes. For a connector that a person added themselves, a short, plain name and a second try is the remedy when the widget's card says it "Can't reach" the connector. Both cases involve custom widgets, the Claude for iOS beta on the Pro, Max, and Ultra plans.